**`bin` and the shebang line in a TypeScript MCP server**

The `bin` field in package.json maps the server's name to the built entry point, `dist/index.js`. Combined with a `#!/usr/bin/env node` line at the top of `src/index.ts`, it lets hosts launch a TypeScript Model Context Protocol (MCP) server with `npx -y {service}-mcp-server`. The SDK v2 guide in Anthropic's mcp-builder skill includes the field in its template:

```json
"bin": { "{service}-mcp-server": "dist/index.js" }
```